**The revocation error stays after Retry**

If `CRYPT_E_NO_REVOCATION_CHECK (0x80092012)` persists on a Windows device after the git workaround and a click on **Retry** in the **Plugins** page banner of Claude Desktop on 3P, look at the address in the settings, since git doesn't warn about a mismatch. The address is built from `https://`, the host name plus any port in the marketplace entry's `url`, and a trailing slash:

```powershell
git config --system http.https://git.example.com:8443/.sslBackend schannel
git config --system http.https://git.example.com:8443/.schannelCheckRevoke best-effort
```

This form replaces `https://github.com/` for plugin marketplace entries with `"source": "git"`, and the commands need an administrator terminal.